**February 16, 2027: the fallback review in Auto mode stops**

At 18:00 UTC on February 16, 2027, which is 10 AM Pacific Time, every organization loses the fallback that reviews Auto mode actions in Claude Desktop when the model provider gives no review. Deployments on Amazon Bedrock Mantle are included. The fallback belongs to Claude Code, the software that runs Claude Desktop's sessions, and it is called the built-in safety check.